Netlify Enterprise lets teams deploy from Claude to production, according to its Claude Marketplace listing. Apps, sites and agents can be shipped straight from Claude Code or from Claude artifacts, and their destination is a global edge network. The listing adds that preview URLs are provided on every change.